**Are there worked examples of what a good MCP eval question looks like? I learn better from samples.**

There are four in the mcp-builder skill's evaluation guide in Anthropic's anthropics/skills repository. A GitHub MCP example is a multi-hop question needing deep exploration, with the answer `Python`. The Project Management MCP example requires understanding context without keyword matching and resolves to `Product Manager`. For an Issue Tracker MCP, the sample is a complex aggregation over several steps, answered by `alex_eng`. A CRM MCP example demands synthesis across multiple data types and ends in `Healthcare`. All four draw on historical or completed data, and each has one simple answer that can be verified.